Omar administers Claude for a software company that is choosing between plans. Eight of its 200 employees do authorized penetration testing on the company's products, and he wants adjusted safeguards for those eight alone.

The Cyber Verification Program (CVP), Anthropic's program for verified security professionals, has three tiers (Defense Access, Red Team Access, and Specialized Access), and the plan decides which are available:

- **Pro, Max, and Ultra:** Defense Access only, for individuals.
- **Team:** Defense Access only, and access applies to every user.
- **Enterprise:** all tiers, with an admin assigning access by role.
- **Claude Console (API):** all tiers, with an admin assigning access by workspace.

A Team plan fails Omar twice: penetration testing belongs to Red Team Access, and Team access would reach every user. With Enterprise or Claude Console, the company can apply for Red Team Access, and he then assigns it by role or by workspace.